Claude Platform OAuth is a Beta Service, meaning prerelease software. It is provided under the developer's agreement with Anthropic, such as the Commercial Terms of Service, and under the Service Specific Terms. Linked billing, which lets a product's customers pay for Claude usage through their own Claude organization, relies on it. While the beta lasts, endpoints, parameters, and behavior can change, and the service might not be suitable for production use.